**`agent.custom_tool_use`, `agent.tool_use` and `agent.mcp_tool_use`**

`agent.custom_tool_use`, `agent.tool_use` and `agent.mcp_tool_use` are the events through which a Claude Managed Agents (beta) session emits a tool call. A call can pause the session when the agent uses a custom tool, which runs in your own system, or when a permission policy requires your confirmation. Check the call's `evaluated_permission` value, named `evaluatedPermission` in Java and PHP and `EvaluatedPermission` in C# and Go. A value of `ask` means you send a `user.tool_confirmation` event.